A bike shop owner starts setting up his Cardputer with Claude Code, goes to help a customer, and returns wondering why the job is waiting on him. The m5-onboard skill in the cwc-makers plugin requires that pause. When the monitored log shows `Enter download mode`, or the script appears to wait at the FLASH stage, Claude must stop and relay the button steps in its own words: hold G0 on the back, briefly press and release RST, keep holding G0 for about one more second, then release.

The skill tells Claude not to move on, retry the script or attempt a software workaround until the user confirms that the screen is dark, because the flash will not start otherwise. A later `Manual reset` prompt is treated the same way: Claude relays the physical step and waits for the user.